A customer support platform sends its Claude traffic through the LiteLLM gateway, calling `/chat/completions`. Agents see only final answers, never the model's reasoning. Still, the hardest tickets fail with timeouts, and the developer has ruled out thinking as a cause because the product doesn't display it.

Thinking is a likely cause anyway. During a long stretch of reasoning, the Claude API keeps a stream open with events that have no text, such as empty `thinking_delta` events. LiteLLM's OpenAI-format routes, `/chat/completions` among them, discard those empty events. The client behind the gateway misses that traffic, and long thinking can run past its timeout. Whether the app shows thinking summaries makes no difference. Any one of three changes avoids it: a longer client timeout, LiteLLM's `/v1/messages` route, or `sse_keepalive_ping_interval_seconds` set to `15` under `litellm_settings` on a LiteLLM proxy.